Following most of the account-linking rules isn't enough for an automated shortcut. Whatever connects a new sign-in to an existing account by address has to honor all of Step 5 (create or link the user's account), down to the address comparison done in your code after the database lookup. If it can't, don't use it. In the Sign in with Claude beta, this test applies to upserts on the email address and to email-based linking by authentication libraries.